**Q: My credential helper sometimes needs to ask the user to sign in. How can it tell whether it should prompt?**

Read `CLAUDE_HELPER_CONTEXT`. Claude Desktop on 3P, the app's third-party mode, sets it for the credential helper script, the executable configured in `inferenceCredentialHelper` that prints the inference credential. Its purpose is to let the script decide whether to prompt the user. Any prompting still has to respect the script's output rules: standard output may hold only the token or the `{"token": "...", "headers": {"Name": "Value"}}` object, never prompt text, and the script must exit with code `0`.